**When a spreadsheet made in Claude needs Excel's full features**

For the full functionality of Excel, Anthropic points users to exporting as .xlsx or CSV, or to Claude for Excel. Another path is to continue in a partner tool, with Airtable, Asana, monday.com, and Smartsheet among the options. These routes apply to Claude Sheets, which offered simple spreadsheet functionality at its beta launch on November 10, 2026, while Anthropic worked on adding more.